An online furniture store watches its product-question assistant on a monitoring dashboard. The morning after a deploy, outgoing calls to Claude have vanished from the traces, although customers are still getting answers. The deploy upgraded the `anthropic` Python SDK from 0.x to 1.x.

SDK 1.x moved its HTTP layer from `httpx` to the maintained fork `httpx2`. Tracing and APM (application performance monitoring) instrumentation that patches `httpx` silently stops seeing SDK traffic after that move. Two examples are OpenTelemetry's `HTTPXClientInstrumentor`, from `opentelemetry.instrumentation.httpx`, and Sentry's `HttpxIntegration`.

Because the loss is silent, the on-call engineer searches for those names directly:

```bash
rg -n -F -e HTTPXClientInstrumentor -e opentelemetry.instrumentation.httpx -e HttpxIntegration src/
```

Any hit that the team relied on to observe Claude calls goes on the upgrade checklist as instrumentation that no longer covers the SDK.